**Q: I'm new to Claude. I'm halfway through a long conversation and want a different model. Do I have to start a fresh chat?**

A new chat isn't needed. In Claude, you can change the model at any point in a chat, however far along it is. The change applies starting with Claude's next response, so the newly chosen model writes the reply that comes after you switch. For example, if you pick Claude Sonnet 5.5 partway through a conversation, Sonnet 5.5 takes over from the next response. The control for this is the model name shown next to the send button.